**Q: Our Claude for Government tenant has several organizations, including a couple we deactivated. As tenant administrator, can I ask the Ask Claude panel about all of them together?**

Yes. For a tenant administrator, Ask Claude can read the same data for any of your organizations that it reads for the open one, such as members, seats, usage, limits, and credits. It can also read usage totals across them, with deactivated organizations included.

Claude can additionally read summaries of the tenant's **Identity and access**, **Seats**, **Billing**, **Readiness**, and **Admins** pages, and those summaries include the names of billing accounts. Usage and credit reports are withheld while the **Organization Analytics connector** setting is off and locked at the tenant level.